Before a draft ships, a marketing team may want a final check. At other times it may want to audit copy to see whether voice and terminology stay consistent, or to screen text for legal flags such as claims without substantiation and absent disclaimers. All three needs are listed as intended uses of `brand-review`, a skill that Anthropic distributes in the Marketing plugin of its anthropics/knowledge-work-plugins repository.